**Checking this month's cost before deciding to keep an app**

A finance lead who wonders how much a third-party app has billed to their Claude organization this month can look it up, provided they hold the Admin or Billing role. From there they can set a monthly spend cap or cut the app off: click the app, choose **Unlink**, then confirm in the dialog box. Admin and Billing colleagues are emailed about the unlink, with no name attached. All of this happens on the Claude Console's Linked platforms page, the customer's control point for Linked billing, which is in beta on Claude Platform.